**Where each control goes after leaving the cloud provider**

Code sessions in Claude Enterprise accept any SSH host until an administrator sets a list. After Claude Desktop migrates from a cloud provider, that list belongs in Claude Code's managed settings, along with Code session telemetry and session retention (`cleanupPeriodDays`). To govern what tasks report as telemetry and their network egress, administrators use organization settings instead. Access to remote managed MCP servers continues once they are added as connectors, while the Microsoft 365 connector goes on working.